The canvas-design skill in Anthropic's anthropics/skills repository ends its canvas step, where the artwork is made, with an output instruction. Claude is told to deliver the final result as a single, downloadable .pdf or .png file. Alongside it goes the design philosophy that was used, meaning the written aesthetic direction behind the piece, as a .md file.